**I don't have admin rights in our cloud. How do I hand off the setup step when linking an account in Anthropic's Verification Portal?**

Send the setup commands to your cloud admin. For AWS, click **Or use the AWS CLI** in the Verification Portal to see them.

Azure takes more coordination. Include the directory (tenant) ID along with the commands. The first command goes to someone with a Microsoft Entra role such as Cloud Application Administrator, and a subscription owner runs the second.

Ask them to run everything exactly as the portal shows it, since verification checks for that setup. When they're done, click **I've granted access** in the portal.